# Four assumptions that break a Compliance API session export

Export jobs often rest on shortcuts that work for other APIs. These four fail against the session transcripts that the Compliance API returns to Claude Enterprise organizations.

**"If `updated_at` is unchanged, nothing new arrived."** A Claude Duet session, which the remote session endpoints return in beta, can gain messages while its `updated_at` value stays the same. An incremental job keyed on that timestamp misses them, so refetch Claude Duet transcripts periodically.

**"A `user` message without a `delivery` object was typed by a person."** In Claude Tag, the `delivery` object describes how a message reached the session from outside a person's turn, but its absence does not establish a human author. An app posting through someone's Slack account can produce a `user` message with no such object. Claude's answers from that person's own session can show up the same way.

**"The Claude Tag transcript is the channel's history."** Some Slack posts never reach Claude. An organization that needs every post keeps its Slack history as well.

**"A chat and a cloud session with matching text are one conversation stored twice."** With Claude in Chrome, the browser side panel extension, a chat can carry on in a remote session, and either record can hold content that is absent from the other. Keep both. There is also no way to select only the extension's conversations from these two groups, because no field on a remote session or a chat names Claude in Chrome. The export has to take all sessions whose `product_surface` is `cowork_remote` and all chats.